A live sports commentary tool sends a speed setting and an extra header with each Claude Opus 5 request. Moving to Claude Fable 5.2, the developer asks which of the two to keep.

The setting is fast mode, `speed: "fast"`. Claude Opus 5 supports it in research preview with the `fast-mode-2026-02-01` beta header. Claude Fable 5.2 supports it in Messages API requests on the Claude API with no header. The developer can drop the header or leave it, since requests that send it keep working.

`speed: "fast"` itself stays only where fast mode is listed as available for the target model. In Claude Managed Agents it has to be removed. On the Claude API, fast mode for Claude Fable 5.2 costs $16 USD per million input tokens and $80 USD per million output tokens.